**Loading Anthropic Sans in an MCP App rendered by Claude**

Anthropic Sans is served from `https://assets.claude.ai`, and an MCP App can load the font files through `applyHostFonts` only if its content security policy (CSP) allows that origin. The place to allow it is `resourceDomains`, under `_meta.ui.csp` on the UI resource:

```ts
csp: { resourceDomains: ["https://assets.claude.ai"] }
```

Any origin entered there is added to `script-src` and `style-src` too. The list should therefore be limited to origins the developer trusts to serve executable code, and third-party fonts are better bundled into the widget than allowlisted from public CDNs.